**How long do session transcripts stick around?**

*I thought a Claude Managed Agents transcript vanished once the session finished, the way zero data retention would imply. Yet old sessions are still there. What's the actual policy?*

Sessions are stateful resources, and their transcripts persist until you delete them. Claude Managed Agents, which is in beta, is not eligible for zero data retention (ZDR). The one exception is self-hosted Managed Agents under Legacy ZDR. Managed Agents is also not eligible for HIPAA, and that status applies to all of its sub-features. These data handling terms cover three endpoints: `/v1/agents`, `/v1/sessions` and `/v1/environments`. To remove a transcript that you no longer want kept, you need to delete it yourself.